**Q: The integration-management skill tracks every counterparty consent I need after closing, so I figured it also writes the request letters. Doesn't it?**

No, drafting is outside its scope. The integration-management skill in Anthropic's corporate-legal plugin says that it does not draft consent request letters, and it does not draft novation agreements either. According to the skill, those documents are produced by the written-consent skill or by outside counsel. Its own part is tracking: the post-closing integration tracker records each consent's counterparty, deadline, status and assignee, and the status report shows how many consents are obtained, in negotiation, not started or refused.